A museum's membership officer changed the monthly newsletter, checked twenty different measures afterward, and found one that passed the usual statistical bar. She wonders whether to celebrate. This is the multiple comparisons problem, which the statistical-analysis skill in Anthropic's Data Analyst plugin explains: when many hypotheses are tested, some come out "significant" by chance. Testing 20 metrics at p=0.05 means that about one will be falsely significant, so her single hit is what chance alone would be expected to produce. The skill gives Claude two remedies. One is the Bonferroni correction, which divides alpha (the significance level) by the number of tests; here 0.05 would be divided by 20. The other is to report how many tests were run. Claude is also told to note it when many segments were examined before one was found to differ.